**Q: I cloned the cwc-workshops repo and went looking for the design mockups in "How We Claude Code". Does phase 2 really have nothing but a prompt?**

That's right. In Anthropic's `anthropics/cwc-workshops` GitHub repository, phase 2 (`phase-2-planning`) of the "How We Claude Code" workshop sample ships as a prompt only. The file is `how-we-claude-code/phase-2-planning/PROMPT.MD`, and you run it yourself to reproduce the design explorations. Phase 1 works the same way, with its own `PROMPT.MD` for reproducing the product spec. Phase 3 (`phase-3-verify`) is the fully built artifact, a Vite + React todo app. The workshop's README marks the sample as not maintained and not accepting contributions.